# Reading versus changing: screen-share methods in the Zoom Video SDK for Web compared

Many screen-share methods in the Zoom Video SDK for Web can be grouped so that one reports a state and another acts on it. In the examples of the partner-built Zoom plugin's screen-share guide, the reporting methods are called directly and the acting methods are awaited. All of them belong to `stream`, the media stream returned by `client.getMediaStream()`.

| Area | Reads | Acts |
|---|---|---|
| Share audio | `getShareAudioStatus()` | `muteShareAudio()`, `unmuteShareAudio()` |
| Share privilege | `getSharePrivilege()` | `setSharePrivilege(...)`, host only |
| Video optimization | `isSupportOptimizedForSharedVideo()`, `isOptimizeForSharedVideoEnabled()` | `enableOptimizeForSharedVideo(true)` |
| Multiple views (SDK 2.2.10+) | `getMaxRenderableShareViews()`, `getShareUserList()` | `attachShareView(sharer.userId)` |

Share audio is the simplest row: one call returns its status, and two calls mute and unmute the shared sound.

The share privilege determines who may share, and only the host can set it. Its values come from the `SharePrivilege` enum exported by `@zoom/videosdk`: `Unlocked` lets anyone share, `Locked` limits sharing to the host, and `OneParticipant` allows one person at a time.

Optimization has two checks that answer different questions. The first says whether the feature is supported, and the second says whether it is turned on. The feature is meant for video content such as movies and animations.

Rendering multiple share views needs version 2.2.10 or later. The reading methods give the maximum number of views that can be rendered and the list of users who are sharing, and attaching a view for each sharer returns an element to append to a container.